Getting an MCP server into a Claude Code cloud session takes a server definition committed with the code, in the file the session looks up from its working directory: the repo's `.mcp.json`. This works when exactly one repository was attached at the start and no further repository has been added. It doesn't hold for Claude Tag sessions. It also doesn't hold for cloud threads in a project, PR Steward sessions or Approvals classifier runs, which are the session types that load a smaller share of the repository's configuration.